**Q: Our `prependPlugins` list always has the last word on whether sec-default loads in Claude Code. True?**

Not always; there is one exception. `prependPlugins` is the managed setting that defines the whole prepend tier, the organization's tier above the plugins a person installs. Ordinarily the organization's own list decides the seat of sec-default, Claude Code's built-in security mod, at every reload, including by leaving `sec-default@builtin` out. The exception is a Cowork cloud session that asks its organization for its managed settings. Such a session seats sec-default by default, and there a `prependPlugins` list that leaves it out does not unseat it. The reason is that the only such list that session can hold comes from a file the session itself can write.